An escape-room company's staff assistant builds each request from two places. One function adds the room's reset manual with source references switched on. A newer function appends the day's booking notes as a second document, and its author left references off because nobody needs the notes quoted.

The Claude API's citations feature doesn't allow that combination. A single request can't mix documents that have citations enabled with documents that don't, so `citations.enabled=true` has to be set on each document. In Python, one loop over the `document` blocks applies the setting before the Messages API call:

```python
documents = [reset_manual, booking_notes]
for doc in documents:
    doc["citations"] = {"enabled": True}
```

If some background detail about a document should never be cited, the document's optional `context` field can hold it. That field is passed to the model but is not used toward cited content.